A finance manager at a logistics firm is building the month-end close calendar. The engineers call Claude from production code, and the product team also experiments with prompts in playground chats. He needs to know how many bills to expect and when they land.

Because the firm is on a paid usage contract for the Claude API, it receives a usage invoice, which is a bill for consumption over the month. Anthropic aggregates the organization's usage across API calls, playground chats, and other services on the account, so the engineers' traffic and the product team's experiments are combined. The invoice comes from Stripe at the end of every calendar month. This monthly arrangement applies to paid usage contracts. Organizations on prepaid billing get a receipt for each usage credit purchase instead.